**Snapchat Ads – Automations.app: scope and planning skills**

Snapchat Ads – Automations.app is a plugin listed in the Claude marketplace on claude.com. According to its listing, it offers 12 Snapchat Ads skills, which together cover campaign planning, vertical creative, targeting, pacing, Snap Pixel and Conversions API QA (quality assurance), reporting, testing, and optimization. Each skill has its own name and a defined job. Three of them deal with what a campaign aims for, what its ads say and whom they reach.

The first, `snapchat-ads-campaign-planning`, starts from a business goal and turns it into a Snapchat Ads campaign brief. That brief has four parts: an objective, an ad-set optimization goal, a KPI (key performance indicator) and a landing experience.

Creative work belongs to `snapchat-ads-creative-direction`. This skill either drafts or reviews material for mobile-first ads, and its range takes in Snapchat Ads creative, hooks, scripts and format choices. An advertiser can therefore use it to produce new material or to assess material that already exists.

The third skill, `snapchat-ads-audience-review`, concerns the people that the ads are aimed at. It reviews Snapchat Ads audiences at the ad-set level and considers four things: overlap, prospecting, retargeting and test design.

These three skills differ in what they do with their subject. The planning skill produces a brief, the creative skill drafts or reviews, and the audience skill is described as a review.